Claude Code's `dontAsk` permission mode denies calls that would prompt, but it doesn't block everything. Claude still performs actions that need no approval in Manual mode (config value `default`), such as file reads inside your working directories and read-only Bash commands. Most calls that your `permissions.allow` rules approve also run, and so do most calls approved by a PreToolUse hook.